**Q: The Zoom Video SDK for Linux needs Qt5, so I just install Qt5 from my distro's packages, yes?**

No. The SDK does require Qt5 libraries, but they are bundled with it, and the Zoom plugin's `video-sdk/linux` skill in Anthropic's knowledge-work-plugins repository says "do NOT install system Qt5". Copy the libraries from the SDK samples' `qt_libs/Qt/lib/` directory into your project's `lib/zoom_video_sdk` folder, then create a symlink for each one. The skill marks this step as critical.

```bash
cd lib/zoom_video_sdk
ln -sf libQt5Core.so.5 libQt5Core.so
ln -sf libQt5Gui.so.5 libQt5Gui.so
# ... repeat for all Qt5 libs
```